**The managed policy alone is not enough**

Setting up an agent that renders invoices into PDFs, a backend developer attached one AWS managed policy to the identity his tool-running process uses and assumed the permissions were done. A reviewer asked whether anything was missing.

Something was. On Claude Platform on AWS, a Claude Managed Agents self-hosted worker (beta) runs as an IAM principal, and that principal needs two things:

1. The `AnthropicSelfHostedEnvironmentAccess` managed policy, attached to it.
2. Two AWS Security Token Service (AWS STS) actions, `sts:GetWebIdentityToken` and `sts:TagGetWebIdentityToken`.

You grant both STS actions in an IAM policy of your own. The worker is the process that claims sessions from the self-hosted environment's queue and executes tool calls locally, so these grants go to the principal that process runs as.